**Q: What controls how much ends up inside the spans that the Claude API exports to our OpenTelemetry backend?**

That is the job of the content mode. In the Claude API's beta Telemetry Destinations endpoints, a telemetry destination is an OpenTelemetry destination registered for the organization, and its content mode determines what the spans exported to it contain. The type has two possible values:

```
BetaTelemetryDestinationContentMode = "metadata_only" or "content"
```

So the choice is between `"metadata_only"` and `"content"`. Anthropic's OpenTelemetry export guide describes what the spans contain in each of the two modes.